# Two Ways to Send a Zoom Chat Message: Team Chat API and Chatbot API

The Zoom plugin is a partner-built Claude plugin in Anthropic's knowledge-work-plugins GitHub repository, made for planning, building and debugging Zoom integrations. Its team-chat skill includes a short API reference that separates two Zoom messaging APIs by the level at which each one works.

| | Team Chat API | Chatbot API |
|---|---|---|
| Level | User-level | Bot-level |
| Operation listed | Send message | Send bot message |
| Method and path | `POST /v2/chat/users/me/messages` | `POST /v2/im/chat/messages` |

Both operations use the POST method, both paths begin with `/v2/`, and both end in `/messages`, so the middle of the path is what tells them apart. The user-level path runs through `chat/users/me`, while the bot-level path runs through `im/chat`.

For the Team Chat API, the reference also names three typical needs:

- listing channels
- posting to a channel or a direct message (DM)
- thread replies

The Chatbot API entry has no matching list. It gives only the endpoint for sending a bot message.

Neither entry describes request bodies or response fields. The file states that it is "intentionally lightweight" and directs readers to prefer Zoom's official REST reference for the authoritative schema. A developer can use the plugin's pointers to tell which API and which path apply to a task, then take the exact schema from Zoom's official REST reference.